**The recommended text for answering `wait`, model by model**

The recommended wait-answer text is wording that an application includes when it answers Claude's `wait` call, the call Claude makes with async tools on the Messages API when it has nothing to do until a slow result arrives. Its effect is a higher chance that Claude's reply or report reaches the application. On Claude Fable 5 it helps less than on the other models. Pairing it with a tool that messages the user still guarantees nothing, since Claude can write text and then call `wait`.